`budget: null` in a session update removes the spend cap from a Claude Managed Agents session. The resulting `session.updated` event carries `budget: null` too, and has no separate flag for the removal. This step cannot be undone, because a removed session budget can never be added back. A developer who wants the session to stay capped should change the cap's value and leave the budget in place.

```json
{"budget": null}
```